# Comparison: Claude Code changes by provider, versions 2.1.166 to 2.1.172

Claude Code can reach models through the Claude API or through third-party providers such as Amazon Bedrock, Vertex and Foundry. Several changes in this range were tied to one route.

| Route | Version | Change |
|---|---|---|
| Claude API | 2.1.166 | Thinking can be disabled on models that think by default |
| Vertex and Foundry | 2.1.169 | Default 5-minute idle timeout restored |
| Amazon Bedrock | 2.1.172 | Region read from `~/.aws` config files when `AWS_REGION` isn't set |

**Claude API.** Three controls began to disable thinking on models that think by default: `MAX_THINKING_TOKENS=0`, `--thinking disabled` and the per-model thinking toggle. The change covered the Claude API only, and third-party providers were left unchanged.

**Vertex and Foundry.** The restored timeout deals with a stream that has stalled. It aborts after 5 minutes of idleness, where it could otherwise hang indefinitely. Opting out takes one variable:

```bash
API_FORCE_IDLE_TIMEOUT=0
```

**Amazon Bedrock.** The `~/.aws` config files are consulted for the AWS region when `AWS_REGION` has no value set, and this order matches AWS SDK precedence. The `/status` command reports where the region came from, so a user can tell which origin is in effect.